**Worked Example: Letting Setup Create an MCP Tunnel in a Non-Default Workspace**

A developer with research preview access to MCP tunnels on Claude Platform is deploying with Docker Compose on a cloud VM. No tunnel exists yet, so she lets the setup component, a container that provisions the tunnel and its credentials, create one.

Normally programmatic access is enabled by switching on **Set up programmatic access** while creating a tunnel in the Claude Console. Since she is not creating it there, she opens the Workload identity page at `platform.claude.com/keys/workload-identity` and creates the federation rule directly. She notes its ID and her organization ID.

Her rule is scoped to a workspace other than the organization's default, so she names it explicitly:

```bash
# TUNNEL_ID stays unset so a tunnel is created
export ANTHROPIC_FEDERATION_RULE_ID=fdrl_...
export ANTHROPIC_ORGANIZATION_ID=00000000-0000-0000-0000-000000000000
export ANTHROPIC_WORKSPACE_ID=wrkspc_...
```

Had she omitted the last line, setup would have used the default workspace. With it, the new tunnel is created in her chosen one.

Next she mints an OIDC JWT from the VM's identity provider, requesting the same audience that the rule specifies, and stores it in `ANTHROPIC_IDENTITY_TOKEN`. Then she runs:

```bash
docker compose run --rm setup
```

A later rerun against the same `data/` directory picks up the saved tunnel ID and certificate authority (CA) rather than creating another tunnel. Setting `TUNNEL_ID=tnl_...` to a different, Console-created tunnel would attach to it and register a new CA, as would starting from an empty `data/`. With two certificates already active, she would first revoke one in the Console.